**The bot stays silent instead of sending a pairing code**

Three times now, Ingrid has messaged her new bot, and no code has come back. She is a bioinformatician linking a chat app to Claude Code so that she can check on pipelines from home, and she is stuck at the step that connects her account.

Her bot belongs to a Claude Code channel, an MCP server plugin that pushes messages into a running session; channels are in research preview. When a Telegram or Discord bot doesn't respond during pairing, the thing to check is whether Claude Code is running with the `--channels` flag for that plugin. If not, she exits and restarts with the matching command:

```bash
claude --channels plugin:telegram@claude-plugins-official
```

```bash
claude --channels plugin:discord@claude-plugins-official
```

She then runs `/mcp reconnect plugin:telegram:telegram` or `/mcp reconnect plugin:discord:discord` and messages the bot again.